"Clear Help Triggers" is the first best practice in the Form Completion Assistant use case of the partner-built Zoom plugin (anthropics/knowledge-work-plugins). It concerns the buttons a customer clicks to ask for co-browsing help, where a support agent joins to guide them through a form. The use case recommends three placements: at the top of the form, where the button stays always visible, at the beginning of each complex part of the form, and near field labels that are confusing.